# Migration guide: retire the timer script that calls `sessions.create`

Suppose a server runs a script every morning whose only job is to open a Claude Managed Agents session. A *scheduled deployment* can take over. It runs an agent on a recurring cron schedule and creates a session by itself at each firing, which makes it the right fit for any predictable cadence, such as nightly triage, hourly monitoring or a weekly scan.

**Step 1: reuse the required fields.** `agent` and `environment_id` are mandatory and take the same shapes as in `sessions.create`, so the script's values carry over.

**Step 2: supply a starting event.** `initial_events` needs at least one `user.message` or `user.define_outcome`.

**Step 3: turn on async tools.** New deployments should set `async_tools` to `{"type": "enabled"}`. Each run's session then has async tools. These change how a client answers calls, so review any code that responds to the agent's tool calls before switching over.

**Step 4: create the deployment** with the Python SDK:

```python
deployment = client.beta.deployments.create(
    name="Morning queue check",
    agent=agent.id,
    environment_id=environment.id,
    async_tools={"type": "enabled"},
    initial_events=[
        {
            "type": "user.message",
            "content": [{"type": "text", "text": "Check the overnight queue."}],
        },
    ],
    schedule={
        "type": "cron",
        "expression": "0 7 * * *",
        "timezone": "America/Los_Angeles",
    },
)
```

No beta header appears in this code, although the feature is in beta and requires `managed-agents-2026-04-01`. The SDK adds it automatically for `client.beta.deployments.*` and `client.beta.deployment_runs.*` calls. A team that prefers HTTP posts the same six fields as JSON to `https://api.anthropic.com/v1/deployments`, and must then send `x-api-key`, `anthropic-version: 2026-10-21`, `content-type: application/json` and `anthropic-beta: managed-agents-2026-04-01` by hand.